Share of search across live store results, newly discovered rivals, category position and 30-day rating velocity are the contents of a competitive audit for an app. The workflow behind it first identifies the app's real competitors within a single region, then adds the selected ones to tracking. In the AppFollow AI Toolkit plugin for Claude, this is handled by the `/competitors` command and the `competitors` skill, which works on one platform or both.